Archiving an agent, or deleting the MCP server entry from it, makes a self-hosted Claude Managed Agents server stop sending the JWTs that identify that agent. A window remains, though. Any token sent earlier still works, and its holder can act as the agent at the audience, meaning the receiver that the token was issued for. By default the window lasts no more than 5 minutes. It closes at the time given in the token's `exp` claim.